**Which account posts Claude's approving review**

An approving review from Claude appears on a pull request only if the policy file for Claude Approvals (public beta, Team and Enterprise plans) permits it. The posting account depends on the situation. In a github.com repository where the Claude GitHub App reports the check, the reviewer is `claude[bot]`. When that bot is itself the one that opened the pull request, the Claude Approvals GitHub App has to be added, and the reviewer is then `claude-approvals[bot]`.